Ravi trains models on a remote GPU server and connects to it from Claude Desktop's Code tab over SSH. His laptop has GitHub tooling fully configured, so he assumes opening a pull request will just work.

What matters in an SSH session is the remote machine. When he clicks **Create PR**, Claude pushes the branch and runs `gh pr create` on the server. Both `git` and the GitHub CLI (`gh`) therefore need to be set up there first.

Before clicking the button, Ravi checks two things on the server. He confirms that `git push` works, and he runs this command to confirm that it reports him as logged in:

```
gh auth status
```